`repositories` and `read_only_repositories` are the two repository lists of a Claude Tag Bundle. The first is the write access list, named `Repositories` in C# and Go. The second is the read-only list, named `readOnlyRepositories` in Java and PHP and `ReadOnlyRepositories` in C# and Go. Both belong to the Claude Tag API, in beta for Claude Enterprise organizations only.